MCP servers that come from a Claude Code plugin are named `plugin:<plugin-name>:<server-name>`. To find the middle segment for a marketplace-installed plugin, run `claude plugin list --json` on Claude Code v2.1.335 or later and read `mcpServerNamespace`. The field is present together with the plugin's server definitions, which are listed only if the plugin has some and are stored under `mcpServers`.

```bash
claude plugin list --json
```